**The standing policies of the Model Context Protocol project**

The Model Context Protocol (MCP) is developed in the open, and one set of standing policies binds everyone who takes part. The policies apply in meetings, on Discord, and in every repository under the `modelcontextprotocol` GitHub organization. Group Leads and Facilitators link the list of policies from meeting agendas.

*Conduct.* The Code of Conduct governs every channel, repository and meeting of the project. Reports are sent to mcp-coc@anthropic.com. The Community Moderators handle them under the project's Contributor Ladder and escalate to Core Maintainers when that is needed.

*Competition.* People who work on MCP are often employed by organizations that compete with one another. The project is organized as Model Context Protocol a Series of LF Projects, LLC, which means that the LF Projects policies, including the antitrust policy among them, apply to all participants. MCP also has an Antitrust Policy of its own, which sets out how meetings and standard-setting discussions are conducted.

*Licensing.* The license depends on the kind of contribution. Code and specification contributions are made under the Apache License 2.0, and other documentation is contributed under CC-BY-4.0. Neither kind involves a copyright assignment. The governing text for these terms is the General Project Policies.

*AI assistance.* A separate AI Contribution Policy sets out the rules for using AI when contributing to the project.

A newcomer who joins a meeting, posts on Discord and opens a pull request in the same week is covered by the same policies in all three places.